**The journal-entry skill in Anthropic's finance plugin**

The `journal-entry` skill is part of the finance plugin in Anthropic's GitHub repository anthropics/knowledge-work-plugins. It prepares journal entries with proper debits, credits, supporting detail and review documentation. Its description names four situations for using it: booking month-end accruals (accounts payable, payroll and prepaid), recording depreciation or amortization, posting revenue recognition or deferred revenue adjustments, and documenting an entry for audit review.